**Org-wide Messages API limits: is there an endpoint to read them?**

There is. List Organization Rate Limits, one of the Claude API's beta Organization endpoints, returns the Messages API rate limits for your organization:

```
GET /v1/organizations/rate_limits
```

The path carries no workspace ID or other identifier, since it reports at the organization level. A separate endpoint, List Workspace Rate Limits at `GET /v1/organizations/workspaces/{workspace_id}/rate_limits`, lists the rate limits of one workspace. Choose the shorter path when the question is about the organization's Messages API limits.